Checking how many views and leads a listing received, reading ad results, keeping a catalogue in sync and managing webhooks can all be done on eno.vn from Claude Code. So can posting or editing listings, and looking for something to buy or rent. The tool that provides these functions is the Eno.vn plugin from the Claude plugin marketplace.